**Our events lead just answered a sponsorship question in a Slack thread, and it isn't written down in any doc. It'll definitely come up again. Can Claude reuse her answer?**

Yes. When a question has no doc to cite and a teammate answers it in the thread, tell Claude Tag to save the answer to channel memory, which applies to everyone's threads in that channel:

```text
@Claude remember for this channel: conference sponsorships are capped at $5,000, and the events lead approves each one.
```

The cap and the approver here are an example, so replace them with whatever your teammate said. The next person who asks gets the answer from channel memory instead of waiting for the team. If the policy later changes, tell Claude to update the saved entry.